**So I've added a credential to my Claude Tag Bundle. What does that actually let sessions do, and are there exceptions I should know about?**

Sessions that use the Bundle can then reach the credential's hosts and paths with any HTTP method, and Claude Tag adds the credential to those requests. This follows from creating the credential with the beta endpoint `POST /v1/organizations/claude_tag/bundles/{bundle_id}/credentials`.

The exceptions concern an Anthropic-hosted environment. There, the behavior does not apply to Claude's fetch tool, and it does not apply to API requests and Git operations on GitHub.